**What format does the cursor have to be in an MCP events server? Integer? Timestamp?**

Whatever your server needs. In the MCP Events extension (SEP-3415, created 2026-10-05, Final), the cursor is the value a client uses to resume after a disconnect, and it is opaque and server-defined. It can hold sequence numbers, timestamps or composite positions. That freedom is how a server offers stronger guarantees than the protocol requires. A server wrapping a Kafka topic could expose partition offsets as cursors and provide exactly-once semantics within a partition. A database change-data-capture server could use LSNs as cursors and guarantee causal ordering. Those are choices a server may make, not behavior every server provides.